**Odd one: in the claude-api skill's full eval viewer, some assistant turns with an SVG code block have a Render button and others don't. Is that a bug?**

It's intended. The full viewer adds a "Render" toggle automatically to fenced `html`, `svg` and `json` code blocks inside an assistant turn's `content`. It suppresses that toggle on any turn that already has attachments, so the structured attachment is the one place the artifact comes from. Your turns without the button most likely carry an `attachments` entry.

The practice that follows is one slot per artifact. Put each output in `Turn.attachments`, the attachment list on a trace turn, exactly once and let the viewer render it. Don't also screenshot it into a separate file or rely on a fenced block in the response text.